**Review comments on a runbook draft: "Slack actions while Claude Tag is read-only"**

The draft under review describes Claude Tag read-only mode, which refuses certain manual changes in claude.ai and Slack, for a team using the Claude Tag API (beta, Claude Enterprise organizations only). Each quoted line needs a correction.

> "Channels can't leave Claude Tag while the mode is on."

This is too strong. Deleting a channel in Slack is allowed and removes it from Claude Tag. Manual removal from Claude Tag is refused, except when the channel has a setting that stops the API from removing it.

> "New channels only come from our API calls."

The mode does refuse channel setup in claude.ai's administrative settings. A channel can still enter the API's channel list when someone first uses Claude in it, saves an allowed setting on it, or adds Claude to it in Slack where Claude isn't off.

> "If Claude is off, adding it does nothing."

Slack Connect channels, which are shared with another organization, are an exception. When Claude can't confirm that a full member of your organization did the adding, the channel can be set up regardless, and its stored guest policy is `restrict`.

> "The set of workspaces can't grow."

Hand-adding a workspace from a connected Enterprise Grid is refused. However, the first use of Claude in a Grid workspace sets it up automatically and is allowed, and an organization owner may connect a new workspace or Grid.

> "Workspaces can't be disconnected."

Only the claude.ai route, for a workspace or Grid, is refused. Uninstalling Claude's Slack app remains allowed, and doing so can disconnect a workspace and delete its data. Please add that warning to the runbook.